**From the operator's agent list to an access decision**

The operator of a self-hosted Claude Managed Agents deployment lists agents for an authorization server, and each incoming workload authorization grant (a JWT signed by the deployment) has to match one of them. A match isn't the end: the agent must be allowed the MCP server named in `resource` and the access asked for in `scope`, with the server's default standing in when no `scope` is sent. Matching on `sub`, which can change, or on a shared claim is ruled out. The pair to match is `iss` with `agent_id`.